**SOQL child relationships (subqueries)**

A child relationship subquery in Salesforce SOQL returns child records inside a query on their parent:

```
SELECT Id, (SELECT Id, Email FROM Contacts) FROM Account
```

The inner `FROM` takes the relationship name, not the object name. That name is usually the plural, and for custom relationships it has the form `ChildObjects__r`. It can be found by describing the parent and reading `childRelationships[].relationshipName`. The Salesforce reference in Anthropic's claude-tag-plugins repository states that these subqueries nest up to 5 levels, where older API versions allowed 1.